**A feature flag that toggles a tool**

Consider a feature flag that switches a plain tool on for some requests and off for others. If it flips during a Claude Fable 5.1 conversation on the Claude API, the tool list gains or loses an entry, and every thinking block minted before the flip fails the prefix check, the test that content ahead of a replayed block is unchanged. No definition was edited, yet the damage equals that of an edit. Preserved thinking labels this case `tool_set_changed`.